**I treat 5xx responses as "nothing happened." Does that hold when denying a connector request through the Claude API returns 503?**

It doesn't hold here. The Deny Connector Request endpoint, `POST /v1/organizations/connector_requests/{directory_connector_id}/deny`, does its work in steps, and each step takes effect on its own. A `503` therefore means the call may have stopped part of the way. Members it had already denied stay denied.

To recover, repeat the call, which finishes it. The call is accepted as a retry even when the Connector Request (the gathered member requests for that directory connector) is already `denied`. The endpoint belongs to the beta Connectors API, which requires `anthropic-beta: ce-connectors-2026-09-16` and serves Claude Enterprise organizations that don't have HIPAA readiness enabled.